Mei maintains a metrics dashboard that runs on a server in a data center. She plans to add a button that starts Claude Code on a latency problem, and she is unsure whether Claude Code has to be installed on that server or whether the work would happen there.

With a Claude Code deep link, a `claude-cli://` URL that starts a terminal session, the place where the link lives and the place where the session runs are separate. The link can be hosted anywhere, provided the platform displaying it allows custom URL schemes. The session always opens locally, on the computer where the click happened. When a colleague clicks Mei's button from a laptop, Claude Code starts on that laptop, so the laptop is the machine that needs the `claude-cli://` handler registered.